A span named `anthropic.test` in your observability platform confirms that a Claude API OpenTelemetry destination delivered its test. The Claude Console gives feedback too, reporting that the test span was received or describing how delivery went wrong. To trigger this check, save the destination, and on the destination page that then opens, click **Send test**.